**Reporting a failed lookup from an MCP tool with structured output**

Suppose a weather tool on a Model Context Protocol server cannot fetch alerts and has nothing but a message to return. Sending that message as a plain text result is wrong if the tool has promised structured content of a declared shape, since the result would not conform. Marking it as an error result solves this, because validation skips error results. The declaration that creates the obligation is the tool's output schema.